**Q: Does capitalization matter when I type a plugin server's name in Claude Desktop's org settings? I lowercased everything to keep it tidy.**

Yes, it matters, so restore the original spelling. Among its changes for third-party (3P) deployments, which use the organization's own model provider, Claude Desktop v5.11492.0 (2026-11-12) updated the help for `orgPluginSettings` and `managedMcpServers` on this point. A plugin server's name must be written exactly as the plugin declares it, capitals included.

If a plugin declares its server as `TeamNotes`, for example, write `TeamNotes` and not `teamnotes`. Look up the name in the plugin's own declaration and copy it character for character.